A person who shared a Claude chat and then kept talking with Claude may find that viewers can't see the latest exchanges. That is expected: a shared snapshot covers what was sent before sharing, and later messages are private by default. To bring those newer messages into the snapshot, the person takes two steps in order, first unsharing the chat and then sharing it again. The refreshed snapshot includes the messages added since the earlier share.